An engineering manager at a travel booking company is merging several specialist assistants into one agent. Five teams will keep adding to it, and she wants written rules before they start.

Anthropic's single-agent-loop-kit repository on GitHub (`anthropics/single-agent-loop-kit`) includes a template for that arrangement at `skill/templates/CONTRIBUTING-skills.md`. It opens with "One agent, many teams." The file states who owns what, and what has to be true before a new skill or tool ships. It also covers requests for system prompt changes and the retirement of skills.

The template tells its users to adapt the names and paths to their own repo, so she edits those to match her teams and folders. The kit is a reference implementation that is not maintained and does not accept contributions.